A plant IT administrator is asked to bring data from SAP and a shop-floor execution system into Claude, and neither is among the connectors that the Claude for Manufacturing plugin works with directly.

The plugin's `custom-connector` skill responds to "we use SAP" or "can you reach our MES?" It works down a ladder of seven tiers:

1. A vendor MCP, meaning an MCP server that the vendor publishes
2. A community MCP
3. A scoped API wrapper
4. A read-only database view
5. A Zapier bridge
6. Screen automation, as a last resort
7. A scheduled export

The skill stops at the highest rung that actually works for the system in question. If the administrator's system has a working community MCP but no vendor one, the search ends at tier two.